**How to adapt an MCP App for phones and tablets**

These steps are for developers of an MCP App, an interactive interface displayed within a Claude conversation, who want it to work well in Claude on mobile.

1. **Plan for a range of widths.** The layout has to hold from a 320pt minimum up to tablet size. Let content reflow as the width changes, and avoid fixed-width layouts.
2. **Use the whole width.** Side margins waste space on a small screen, so build full-width layouts.
3. **Respect safe areas.** The safe area is the region that the mobile navigation bar and chat input don't obscure. Honor it on notched devices so that controls remain usable.
4. **Size every tap target.** The minimum is 44 x 44pt, following the Apple HIG and Material guidelines. Leave enough space between interactive elements that a finger doesn't hit the wrong one.
5. **Replace small text links with buttons.** Larger, thumb-friendly buttons are preferred on touch screens.
6. **Move primary actions down.** The lower portion of the screen is within natural thumb reach, so a control such as a confirm button belongs there, inside the safe area.
7. **Add your brand within the host's look.** The app should feel native to its environment, with a consistent visual hierarchy and accessibility standards intact. Accent colors, custom controls, and content are the places to express brand identity.